The slack-search skill, included in the partner-built Slack plugin in the anthropics/knowledge-work-plugins repository, separates Slack searching into two modes. Natural language questions, such as "What is the deadline for project X?", are described as best for fuzzy, conceptual searches where the exact keywords are not known. Keyword search, such as `project X deadline`, is described as best for finding specific, exact content.